Anthropic's 2026 State of AI Agents Report includes a chapter called "The current landscape," which describes how organizations deploy AI agents. Its first finding was that more than half of the organizations surveyed, 57%, used agents to handle multi-step workflows. A much smaller share, 10%, used agents that perform only single-step tasks. The report reads this as evidence that organizations were putting agents to work well beyond chat interfaces and single-step automation.